To bring frontier AI directly into the way it works and delivers for clients, KPMG integrated Claude into the platform that runs its tax business, according to Todd Lohr, KPMG US Vice Chair and Head of Client Technology & Innovation, speaking in November 2026. That platform is Digital Gateway, which the firm sees as market-leading for how it delivers services. With Claude built in, KPMG launched the offering under the name Digital Gateway Powered by Claude.